**Does Claude keep its reasoning from previous turns?**

No single answer covers every model on the Claude API. A developer who moves a multi-turn application from one Claude model to another should check again how much past reasoning the new model retains, because each model has its own behavior here. The reasoning in question is held in content blocks that carry a signature and are resent with the conversation history. Those are the thinking blocks of earlier turns, and the choice of Claude model determines which ones are kept.